**What the Claude Console is for**

The Claude Console is the place where an organization that builds with the Claude API manages its setup. It covers four activities: creating API keys, adding users to the organization's team, setting up billing, and experimenting with Claude on the Workbench. An organization reaches these functions by creating a Claude Console account, and its API access is subject to Anthropic's Commercial Terms of Service.